**`rbac_group_owner_access_unconfirmed` (Claude organization API error)**

`rbac_group_owner_access_unconfirmed` is an HTTP status 400 error code in the Claude organization API. It signals that the API could not finish checking whether an RBAC Group in the request grants owner access, and so it made no change. Retrying the same request will not help. The change has to be made in the organization's admin settings in Claude. The accompanying details object, `RBACGroupOwnerAccessUnconfirmedErrorDetails`, holds this field:

```
error_code: "rbac_group_owner_access_unconfirmed"
```